After a Claude Message Batch ends, the program has to know which output belongs to which input. The approach in the Anthropic Python SDK is to label requests up front with numbered IDs like `f"classify-{i}"`, then loop over `client.messages.batches.results(batch.id)` and keep the entries where `result.result.type == "succeeded"`. Those outputs go into a dictionary under the label that came back with them. The field that carries the label is `custom_id` on the request and `result.custom_id` on the result.